An i7 Quad Core or better processor and 3.0 Mbps of bandwidth are what 1080p demands, while 720p asks for half that bandwidth, 1.5 Mbps, and only a minimum-spec CPU. Both sets of numbers describe Group HD in Zoom Meetings rather than the Zoom SDKs. The partner-built Zoom plugin for Claude gives them among the account requirements in its HD video resolution guide.